Two teams manage Claude Code at the same bank branch network. Desktop engineering installs a file that fixes the set of MCP servers, and the platform team lists extra remote servers in managed settings. Both define `records`, with different URLs. When the platform team changes its URL, users keep reaching the old one.

The file is `managed-mcp.json`, which takes exclusive control of MCP. The list is `managedMcpServers`, a managed setting supported from Claude Code v2.1.259. Deployed together, they combine: Claude Code loads the file's servers and the provided servers side by side. If both define a name, the `managed-mcp.json` entry takes precedence, so the platform team's `records` definition was never the one in use.

The teams can update `records` in `managed-mcp.json`, or remove it from that file so the `managedMcpServers` entry loads. Servers with names that don't collide load from both places.